A technical writer suspects that an outdated style guide is still sitting in her team's Claude project. The administrator helping her wants to check the item's details without pulling the whole text, then read it if necessary.

Anthropic's Compliance API addresses project documents by `{document_id}`:

```
GET /v1/compliance/apps/projects/documents/{document_id}/metadata
GET /v1/compliance/apps/projects/documents/{document_id}
DELETE /v1/compliance/apps/projects/documents/{document_id}
```

The `/metadata` sub-path returns metadata for the document without the content body, which suits the first check. The plain `GET`, named "Get project document content", gets detailed information for that specific document. `DELETE` on the same document path deletes a project document for compliance purposes. None of these paths includes a `{project_id}`; the document's own identifier is the only placeholder the administrator fills in.